# Reading Trends in Marketing Data

A single number says little about direction. The performance-report skill in Anthropic's marketing plugin (GitHub repository anthropics/knowledge-work-plugins) reflects this in its dashboard principles, which call for trends over time rather than just point-in-time snapshots, and for comparison context in the form of prior period, target and benchmark. The same principles put metrics tied to business objectives ahead of vanity metrics and group them by funnel stage or business question.

The skill names five patterns to look for. A *directional trend* is a metric that stays up, down or flat over 4+ periods. An *inflection point* is where performance changed direction, and the question is what happened then. *Seasonality* is a predictable pattern by day of week, month or quarter. An *anomaly* is a one-time spike or drop, examined for its cause and whether it is repeatable. A *leading indicator* is a metric that changes first and predicts future outcomes.

The analysis itself runs in seven steps. The analyst first charts the metric over time, with at least 8-12 data points for a meaningful trend. Next comes the overall direction, classed as upward, downward, flat or cyclical, and then the rate of change, which shows whether movement is accelerating or decelerating. The fourth step overlays key events: campaigns launched, product changes and market events. The fifth compares results to benchmarks or targets, and the sixth identifies correlations with other metrics. The last step forms hypotheses about causation and plans tests to validate them.